The `tres-asset-balance-validation` skill in the TRES Finance plugin for Claude Code compares TRES wallet balances with DeBank. In its report, Claude must place a purple dot next to the asset name on every DeFi position asset row. The dot is an 8px CSS circle colored `#a855f7`:

```html
<span style="display:inline-block;width:8px;height:8px;background:#a855f7;border-radius:50%;margin-right:6px;vertical-align:middle;"></span>
```

Emojis and inline SVGs are not allowed for this marker, since they may not render in all viewers.